**Q: Any way to find stale or contradictory instructions across my Claude Code config?**

Yes. Type this at the Claude Code prompt:

```text
/doctor prompt-audit
```

Claude then checks your `CLAUDE.md` files, skills and other configuration for outdated or conflicting instructions. The audit runs instead of the regular `/doctor` setup checkup, not in addition to it. Use plain `/doctor` when the question is about your setup, such as installation health, extensions or permissions, and add `prompt-audit` when the question is about your instructions.

The `prompt-audit` subcommand requires Claude Code v2.1.283 or later, so update first if you're on an earlier version.